# Worked example: an in-house proxy with an existing token tool

A platform team runs its own proxy in front of Claude models and wants to use it as the inference provider for Claude Desktop on third-party (3P). The company has Macs and Windows machines, plus an executable that already fetches a credential for the proxy.

**Checking the API.** The proxy has to implement the Anthropic Messages API. The team confirms that `POST /v1/messages`, the required endpoint, handles both streaming and tool use. The proxy has no `GET /v1/models`. That endpoint is optional, but without it Claude Desktop cannot discover the available models, so the administrator plans to list them.

**Picking the credential.** Because tooling for the credential exists, the team chooses a credential helper, the option behind `inferenceCredentialHelper`. A helper is an executable that prints the credential to stdout at runtime, and the team checks that its tool does so.

**Filling in the app.** On a single test machine, the administrator opens **Developer > Configure Third-Party Inference…**, goes to **Connection**, and sets **Inference provider** to **Gateway**. The **Gateway credentials** card gets these values:

- **Credential kind**: **Helper script**
- **Gateway base URL**: `https://llm-gateway.example.corp`
- **Helper script**: the absolute path to the tool
- **Gateway auth scheme**: **x-api-key**, which this proxy expects, in place of the default **Bearer**

**Gateway API key** belongs to the **Static API key** kind, where a placeholder is entered if the gateway has no key, so the team skips it.

**Rolling out.** Once testing succeeds, the administrator reopens the window and clicks **Export**. MDM takes a `.mobileconfig` file for macOS and a `.reg` file for Windows.